**`tool_runner` and `toolRunner`: the two-toolset call side by side**

`client.beta.messages.tool_runner` (Python) and `client.beta.messages.toolRunner` (TypeScript) run Claude's agentic loop with the beta browser and computer toolset instances together, shown here as `browser` and `desktop`. Streaming is on, and the eager option lets a call start before the response ends.

```python
runner = client.beta.messages.tool_runner(
    model="claude-opus-5-6",
    max_tokens=1024,
    tools=[browser, desktop],
    messages=[
        {
            "role": "user",
            "content": "Copy the heading on example.com into the open text editor.",
        }
    ],
    stream=True,
    run_tools_eagerly=True,
)
for stream in runner:
    print(stream.get_final_message())
```

TypeScript spells the options `tools: [browser, desktop]`, `stream: true` and `runToolsEagerly: true`, and reads each message with `await stream.finalMessage()`.